**Timeline: from attached floor plan to saved layout in Claude for Manufacturing**

In the Claude for Manufacturing plugin, the daily-production-report skill loads its floor-schematic reference at step 9a. That reference reads and writes the record defined in `../../../shared/contracts/floor-layout.md` and takes its look from the *Floor schematic* component of `../../../shared/artifact-style.md`. Setup proceeds in this order.

**Trigger.** The user attaches a floor plan, or asks for a floor view when no layout is on file. Setup is attended and is done once per site.

**Turn 1, opening.** After reading the drawing, Claude is to state how many machines, unlabeled shapes and areas it found before anything else, which lets the user spot a missed machine. A total that the plant does not expect gets checked first.

**Turn 1, the ask.** Claude shows the proposed layout and asks. Under "two turns, never one", shared with `onboarding` and `../../../shared/approval-gates.md`, the yes reaches only matches displayed with both spellings.

**Turn 1, close.** Claude asks for a name or role to put on the confirmation and never takes it from the account. Without one there is no save: Claude asks again, and the rows remain `proposed`.

**Turn 2, write.** The layout goes into the plant profile at `profile_path` as a `### Floor layout - <site>` section. Only confirmed rows get `mapping_status` `confirmed`; the rest are `proposed` or `unmapped`. `Layout version` is incremented, and no other line of the profile changes. The earlier yes covers this save, so no further approval is asked.

**Turn 2, report.** Claude says "saved" and names the page only after the `saved` check confirms it. Without the artifact tools, or with the page refused, it says the layout exists in this task's `profile_path` only and lasts only for this task.

**Later tasks.** A saved layout rides the plant setup page, and `plant_setup.py find` locates it with no file attached.